**Porting guide: carrying a repository-skills session from Python to Java, PHP, C#, or Go**

A Python prototype on Claude Managed Agents (beta, header `managed-agents-2026-04-01`) obtains skills, which are `SKILL.md` instruction directories, from a code base with this call:

```python
session = client.beta.sessions.create(
    agent=agent.id,
    environment_id=environment.id,
    resources=[
        {
            "type": "github_repository",
            "url": "https://github.com/org/repo",
            "mount_path": "/workspace/repo",
            "authorization_token": "ghp_your_github_token",
        },
    ],
)
```

Nothing in the request mentions skills. It is the same request used for any GitHub mount, and the mount triggers a scan of the root `.claude/skills` directory when the session starts. The port therefore needs no upload code and no additions to the agent's skill array for these skills.

Field names vary by SDK:

| Python | Java, PHP | C#, Go |
| --- | --- | --- |
| `mount_path` | `mountPath` | `MountPath` |
| `authorization_token` | `authorizationToken` | `AuthorizationToken` |
| `checkout` | `checkout` | `Checkout` |
| `skills` (on the agent) | `skills` | `Skills` |

These behaviors carry over in every language:

- The mount path is optional. Omitting it places the repository at `/workspace/<repo-name>`.
- A private repository requires a token with access to it, issued through the personal access token flow that all repository mounts use.
- Skills attached through the agent's array keep working next to repository skills. If names overlap, whether with an attached skill or with one from a second mounted repository, both are available and the agent receives a separate path for each.
- Repository skills load without a review step, so the `url` must point to a repository you trust.

Platform matters more than language. Discovery runs in cloud sandboxes. On Amazon Bedrock, agents get skills from folders, without the Skills API or a GitHub repository.